**Q: I use example-based prompts for text all the time. How would that even work when the input is a picture?**

It works through one-shot prompting, which means giving Claude a single worked example before the real task. For a counting job through the Claude API, build the message in three parts. First, include an example image whose count you already know. Second, state the correct answer for that image in text. Third, add your target image and ask about it. The example and the target both go within your message. The solved example gives Claude a reference point for the type of analysis you want, and that can improve accuracy on the target image.